**Cleanup after a `wag` credential takes over**

A `wag` credential lets an agent in self-hosted Claude Managed Agents use a workload authorization grant (beta) in place of a token that you supply. If it replaces another vault credential, two cleanup actions follow. Once nothing uses the earlier secret, revoke it at the place where it was issued. Also delete its credential from the vault. Deletion is the right choice here because archiving can leave a secret stored.